An address beginning `EQ` or `UQ` and running to 48 characters is what Claude expects for a TON wallet being added to Tres Finance. For STELLAR it expects 56 characters starting with `G`; for RIPPLE, 25–34 characters starting with `r`; for CARDANO, an `addr1` prefix and a length above 50. NEAR allows two forms, a `.near` ending or 64 hex characters, and ALGORAND calls for 58 uppercase Base32 characters. These formats are set out in the validation step of `tres-wallets-upload`, a skill in the TRES Finance plugin for Claude Code.